Two engineers disagree about a snow-conditions bot on Claude Haiku 4.5 that uses thinking and a weather-station tool. One says Claude's reasoning stops taking up room the moment the tool is called. The other says it stays forever unless their code deletes it.

Both are wrong for this model. Claude Haiku 4.5 strips previous thinking blocks, as do earlier Haiku models, Opus models before Claude Opus 4.5 and Sonnet models before Claude Sonnet 4.6. On the turn that carries the `tool_result`, the thinking block is still part of the input: it must be returned unmodified, and it counts toward the context window. When the skier sends a new `user` message after the cycle, the Claude API drops that block automatically even if the application passes it back, and its tokens stop counting.

No deletion code is needed. Thinking block clearing can override this default.